A sales operations lead has a spreadsheet export of monthly deal counts and needs a chart for tomorrow's review. The quick plots she has made before looked plain and unfinished, and she wants something she can drop into a deck without restyling it. The graphing skill, part of the claude-tag-data-viz plugin in Anthropic's anthropics/claude-tag-plugins GitHub repository, is meant for this request. It applies when a user asks to chart, graph, plot, or visualize data and wants something better than raw matplotlib defaults. The skill composes polished charts from tabular data using a set of helpers called the chartkit primitives. Supported forms include timeseries, bar, line, area, pie, scatter, or anything else the data calls for. Output can be a PNG, an SVG, or a self-contained interactive HTML page.